Before designing any screens, the developer of an escape-room booking assistant wants a smoke test: one Python script that hands Claude a remote tool server and prints what comes back.

The MCP connector suits this. It is a beta Messages API feature that connects to remote Model Context Protocol (MCP) servers without a separate client, and it is called through the Python SDK's `client.beta.messages.create`. The script below asks `claude-opus-5-6` what tools it has:

```python
client = anthropic.Anthropic()

response = client.beta.messages.create(
    model="claude-opus-5-6",
    max_tokens=1000,
    messages=[{"role": "user", "content": "What tools do you have available?"}],
    mcp_servers=[
        {
            "type": "url",
            "url": "https://example-server.modelcontextprotocol.io/sse",
            "name": "example-mcp",
            "authorization_token": "YOUR_TOKEN",
        }
    ],
    tools=[{"type": "mcp_toolset", "mcp_server_name": "example-mcp"}],
    betas=["mcp-client-2025-11-20"],
)

print(response)
```

`mcp_servers` holds the connection, and the toolset enables all of that server's tools with default configuration. She replaces the URL and token with her booking vendor's values and keeps `name` equal to `mcp_server_name`.